The `Setup` hook event in Claude Code is meant for work that you start deliberately from a CI job or a script, such as installing dependencies one time or running scheduled cleanup. It fires on `claude --init-only`, `claude -p --init`, and `claude -p --maintenance` rather than on every launch. Initialization that belongs to each session is a different job, and the `SessionStart` hook event is the one to use for it.